**Building a live view of delegated work**

Kwame's code-audit tool hands pieces of a repository to subagents, the helper agents that take on delegated tasks. His dashboard stays blank until everything finishes, and he cannot tell which completion belongs to which request. The tool uses the Claude Agent SDK for TypeScript.

Three releases added what the dashboard needs:

- Version 0.2.45 added the `task_started` system message to the SDK stream, emitted when subagent tasks are registered.
- Version 0.2.47 added a `tool_use_id` field to `task_notification` events, for correlating task completions with the tool calls that originated them.
- Version 0.2.51 added `task_progress` events for real-time background agent progress, with cumulative usage metrics, tool counts and duration.

Kwame can create a row on `task_started`, update it on `task_progress`, and match each completion to its call through `tool_use_id`.